**Q: How many engineers at Stripe got Claude Code, and how much setup did each of them have to do?**

According to Anthropic's customer case study on Stripe, the company deployed Claude Code to 1,370 engineers, enabled company-wide. Individual engineers had essentially no setup to do. The case study calls it a zero-configuration setup that works immediately on every developer's machine, which means an engineer could start using the coding assistant without creating an account or reading through configuration options. Stripe's developer infrastructure team took on that work centrally, in line with its view that engineers shouldn't spend time reading manuals or figuring out ideal configurations.